The Claude API advisor tool (beta) enforces a pairing rule: the advisor model must be at least as capable as the executor model. The executor is the request's top-level `model`, and the advisor is the `model` inside the tool definition. An invalid pairing returns `400 invalid_request_error`. For example, a `claude-sonnet-4-6` executor accepts `claude-opus-4-8` as its advisor, while a `claude-opus-4-8` executor does not accept `claude-sonnet-4-6`.